**What is a "vault" in Claude's Managed Agents?**

*I'm new to the Claude API and keep seeing vaults mentioned next to agents. Is a vault a place for files, or something else?*

A vault holds credentials. In the Claude API's Managed Agents beta, a vault is the resource that stores credentials for agents to use during sessions. The API represents it as a `BetaManagedAgentsVault` object whose `type` is `"vault"`. Each vault has an identifier such as `vlt_011CZkZDLs7fYzm1hXNPeRjv`, a human-readable `display_name`, and a `metadata` map of string values. To rename a vault or change its metadata, you call `POST /v1/vaults/{vault_id}`, and example requests to that endpoint carry the beta header `anthropic-beta: managed-agents-2026-04-01`.